A team deciding where its Claude Managed Agents configuration should live is advised to put it under version control. Agents, which hold the model, system prompt and tools, and environments, which sessions reference by ID, are both written as files. Those files are then synced from the command line instead of being created through PHP SDK calls such as `$client->beta->environments->create()`. The CLI command that performs the sync is `ant apply`.